An exit code, stderr and any generated files, but no stdout to read: that is what one kind of Claude API code execution result offers. It occurs on `anthropic.CodeExecutionToolResultBlock` in the Anthropic Go SDK and deserves its own branch, apart from readable results and errors. Its `b.Content.Type` is `"encrypted_code_execution_result"`.

```go
case anthropic.CodeExecutionToolResultBlock:
    switch b.Content.Type {
    case "encrypted_code_execution_result": // no readable stdout
        fmt.Println("exit:", b.Content.ReturnCode, "stderr:", b.Content.Stderr)
    }
    for _, output := range b.Content.Content {
        fileIDs = append(fileIDs, output.FileID)
    }
```